**Test values that break a web tool configuration**

Placeholder hosts from local development do not survive validation in Claude Managed Agents (beta header `managed-agents-2026-04-01`). `localhost` fails, as does anything under `.localhost`, `.local`, `.internal`, `.localdomain` or `.invalid`. A one-word name like `intranet` fails for having a single label. Switching to a numeric address does not help, since IPv4, IPv6, bracketed addresses and shorthand like `127.1` are all turned away. These refusals apply to the `web_search` and `web_fetch` tools, in `allowed_domains` and in `blocked_domains`.